An admin who relies on the Mobile app restriction setting to limit the Claude Duet desktop app will find that it has no effect there. What the app obeys is the organization's Claude Duet setting, which has to be on for Team and Enterprise members. That setting, not the mobile restriction, is the one that governs Claude Duet for Mac.